**Preparing an IAM role for Claude Console access (Claude Platform on AWS)**

Before an operations engineer can look at dashboards in the Claude Console for a Claude Platform on AWS organization, the engineer needs an IAM role that permits the sign-in, because AWS IAM federates Console access. With that role assumed, the engineer visits the AWS Console's Claude Platform on AWS page, chooses between the two Console roles, **Developer** and **Admin**, and clicks **Sign in**. The permission that the IAM role must carry is `aws-external-anthropic:AssumeConsole`.